`b.Content.Type` is the first field to read on a `BashCodeExecutionToolResultBlock` named `b` in the Anthropic Go SDK. The block's `Content` is a union, meaning one field that can hold different variants, and `Type` identifies the variant. A value of `"bash_code_execution_result"` means that output fields such as `Stdout` and `ReturnCode` apply. Otherwise the example reports `ErrorCode`. The block comes from the non-beta `CodeExecutionTool20260521Param` on `client.Messages.New`.

```go
if b.Content.Type == "bash_code_execution_result" {
    fmt.Println("stdout:", b.Content.Stdout, "exit:", b.Content.ReturnCode)
} else {
    fmt.Println("error:", b.Content.ErrorCode)
}
```